The general counsel of a small game studio receives a letter claiming that one character's artwork copies another company's design. He sees room for a deal and wants to open talks instead of fighting or giving in.

He triaged the letter with the receive mode of `/ip-legal:cease-desist`, a skill in the ip-legal plugin of Anthropic's claude-for-legal repository. Receive mode turns an incoming cease-and-desist letter into a memo listing six options, and option B is Negotiate. When negotiation is the outcome, based on the memo's recommendation and the user's confirmation, the skill tells Claude to start a holding letter or negotiation track in the matter. This route differs from a firm response, which the skill hands to `/ip-legal:cease-desist --send`. The skill only drafts letters, so the studio's counsel remains the one who sends anything, after approval.